**I'm typing the responses for `/v1/organizations/ip_allowlist`. Separate models for GET and POST, or one?**

One model serves both. In this beta Claude Admin API feature (header `anthropic-beta: admin-ip-allowlist-2026-10-22`), the read and the write each return an object with four fields:

```json
{
  "type": "ip_allowlist",
  "ip_ranges": ["198.51.100.0/24", "203.0.113.0/24"],
  "ip_ranges_version": "09b7842f4c2732d8848f1d4c2fa72b037903aaa8568c48d3db55a3c7bed395a8",
  "enforcement": {
    "type": "enabled",
    "admin_access": { "type": "any_address" }
  }
}
```

`ip_ranges` holds the ranges, `ip_ranges_version` identifies this list, and `enforcement` reports the allowlist's state. Model `enforcement` with two shapes. The example shows an allowlist that is on. When it's off, the value is `{ "type": "disabled" }`, which has no `admin_access` field in it.